`req.rawBody` is the property in which the Express.js example of the Zoom plugin's `setup-zoom-webhooks` skill stores the unparsed request body. A `verify` callback passed to `express.json` saves the buffer there, so that Zoom webhook signature verification can run on the raw body and avoid re-serializing JSON. The handler converts it with `toString('utf8')`, and it uses `JSON.stringify(req.body)` only when no raw body exists.

```javascript
app.use(require('express').json({
  verify: (req, _res, buf) => { req.rawBody = buf; }
}));

const body = req.rawBody ? req.rawBody.toString('utf8') : JSON.stringify(req.body);
```